**Q: Does the Claude apps Gateway replace Azure controls for Claude Code on Foundry?**

No. The Claude apps Gateway works alongside an organization's existing Azure controls for access, usage limits, and visibility. For developer tools such as Claude Code running on Microsoft Foundry, it adds three things: per-user identity, dollar caps, and team attribution. Anthropic describes the Gateway this way on its page for the webinar "Claude in Microsoft Foundry: control the cost, prove the value," which was scheduled for November 12, 2026, and listed the Gateway's place beside Azure controls as an agenda topic.